Mei, a mobile developer, already has Claude Code building a feature in its own isolated copy of her repository. She launched it with `claude --worktree feature-auth`. Now a crash report has arrived, and she wants to investigate it without interrupting that work or touching its files.

A second git worktree, meaning another separate working directory with its own files and branch, gives her that. She opens another terminal and repeats the command with a different name:

```bash
claude --worktree crash-fix
```

That starts a second isolated Claude Code session next to the first.

The name is optional. When Mei is in a hurry, she can leave it off, and Claude generates one for her, such as `bright-running-fox`:

```bash
claude --worktree
```